Ingrid, an analyst-developer at an insurance firm, logs in to Claude Code with an Enterprise Admin Console sign-in. She tried to have Claude script its tool calls and got `it isn't offered yet through a gateway or proxy`, although she knows of no gateway.

This is a reason from Code Mode, the experimental feature in which Claude writes JavaScript that makes several tool calls in one step. With her kind of sign-in, the first step is to run `/status` and read the `API provider` value.

If it shows a provider that Code Mode's requirements rule out, such as `Microsoft Foundry` or `Amazon Bedrock (Mantle)`, she turns off Code Mode to stop seeing the line. Any other provider calls for the normal gateway fix: turn Code Mode off if the gateway is administrator-set, needed, or Claude for Government; otherwise remove the gateway's settings and key and connect directly.